**Design note: code execution costs in a research assistant that uses Claude's web tools**

*Context.* We are building a research assistant on the Claude API. It searches the web, fetches pages, and sometimes runs calculations on what it finds using the code execution tool, Claude's sandbox for Bash commands and file operations.

*Billing.* When a request contains web search or web fetch at `web_search_20260209`, `web_fetch_20260209` or a later version, code execution in that request adds no charge on top of standard token costs. The exemption covers two kinds of work: the code that performs dynamic filtering, and any code Claude runs directly. Requests with neither web tool, such as our offline spreadsheet-analysis path, fall under standard code execution pricing, so we budget for that path separately.

*Dynamic filtering.* This is the step in which Claude filters search or fetch results inside the code execution environment before they enter the context window. The API provisions the required code execution on its own when the filtering runs. Our search-only requests therefore leave the code execution tool out of the `tools` list.

*Version constraint.* The current web tools (`web_search_20260209`, `web_fetch_20260209` and later) need `code_execution_20260120` or later as their code execution version. Wherever we combine the tools, we will not use `code_execution_20250825`.

*Data handling.* The code execution tool is not eligible for zero data retention (ZDR). Data in the container is kept for up to 30 days, and we record that figure in the project's architecture notes.